A data engineer asks Claude to look over a pipeline, and Claude issues several tool calls at once. One shell command in the group fails. He remembers that such a failure used to take the other calls down with it, and he wants to know whether it still does.

It stopped doing so in Claude Code 2.1.161, which changed how parallel tool calls are handled. A failed Bash command no longer cancels the other calls in the same batch. Each tool returns its own result independently. In his case, the failing Bash command reports its failure while the remaining calls in that batch still return their results, so a single bad command does not cost him the output of the rest.